**Q: What does the Video Editor AI plugin actually do? Does it generate footage with an AI video model?**

Not according to its listing, which says the initial renderer contains no generative media model. The renderer is the part that produces the output file. Video Editor AI is a plugin in the Claude marketplace, and the listing describes it as a "clip editing studio." It works on a video that is already in your MegaScenes library: it trims and edits that video with cuts, transitions and effects, and the result is saved as a finished MP4. The listing's exact wording on generation is "No generative media model in the initial renderer," so the statement applies to that initial renderer specifically.